Workspaces are not a sufficient boundary between customer traffic and internal use when a company offers Enterprise Frontier Safeguards (EFS) to customers on Claude Platform. The separation has to be made at the organization level. One organization carries the customers' traffic, and a different organization holds the company's own internal use of Claude. Creating one workspace for each purpose inside a single organization does not meet the requirement.